**`claude/code_review` and its two answers**

`claude/code_review` is a prebuilt Claude Approvals classifier that tells a rule whether Code Review passed on a pull request. It answers `pass` when a review finished with no Important finding open, and `fail` when a review finished with an Important finding open. The following rule condition is true while the answer is `pass`:

```yaml
if: "claude/code_review = pass"
```

Claude Approvals is in public beta for organizations on Team and Enterprise plans.